Claude Managed Agents gave Notion an infrastructure layer that product manager Eric Liu called "really essential" because it can do long-running tasks. He described the ability to keep running tasks, manage memory and produce high-quality outputs over time as a super critical layer on top of the model itself. "The best surprise was that we didn't have to set up any of this," Liu told Anthropic, noting that the skills and packages Notion needed were very easy to spin up.